A `ref` in the claude-quickstarts `browser-use-demo`, Anthropic's demo of browser automation with Claude and Playwright, is an identifier for an element on a web page. The demo's JavaScript utilities generate these identifiers. According to the demo's README, refs give reliable element targeting across screen sizes, and they replace pixel coordinates, which the README calls brittle.